**Code review question: a read-only mount at `/mnt/memory/runbooks`**

*A colleague's pull request mounts a read-only volume at our memory store's path, as extra protection for self-hosted Claude Managed Agents sessions. It looks harmless. Approve?*

Reject it, because it would break those sessions. In a self-hosted sandbox (beta), the worker creates each store's `mount_path` directory itself when it claims a session. If anything already exists at that path, it fails the work item. A volume mount puts a directory exactly there, so the path is occupied before the worker arrives.

To protect the store, attach it with `access: "read_only"`, which stops uploads. To keep the local files unchanged as well, disable `bash` for the agent and give it no custom tools or MCP servers that write to the sandbox's filesystem.